**We retired the `cost_center` tag key in claude.ai by archiving it. Can I still clean it off old projects with the Admin API, or is it frozen?**

Cleanup still works. With the Claude Admin API's beta project tag endpoints, you can remove an archived tag key's value from a project. Two other operations are closed while the key is archived: you can't give a project a new value for `cost_center`, and you can't add values to that key's list.

Archiving a single value, rather than a whole key, has a different effect. That value can't be set on any project that doesn't already have it.